Microsoft Foundry offers Claude models in two hosting options, Hosted on Anthropic and Hosted on Azure. Anthropic's API accessed through either one is an Eligible Service for HIPAA purposes, as long as the HIPAA configuration is enabled. Both options require a business associate agreement (BAA) with Anthropic. The eligibility does not extend to Claude Code or Cowork through Microsoft Foundry, which aren't Eligible Services even with the HIPAA configuration on. Organizations running Claude Desktop on third-party (3P), the mode that uses their own inference provider, must keep protected health information out of those sessions.